Noor knows her company's plugin collection as "engineering-tools", and her first draft of a request to change its installation default puts that name in the URL.

The Update Plugin Marketplace endpoint of the Claude API identifies a marketplace by ID. Its path parameter `marketplace_id` is a string holding the plugin marketplace's ID, which starts with the prefix `marketplace_`. A marketplace's `name` and `id` are separate fields, and the `id` is the one that belongs in the path:

```
POST /v1/organizations/plugin_marketplaces/marketplace_01HxQ3v9KpZ2mTn8RwLc4Ys7
```

Noor can have her script check for the `marketplace_` prefix before it sends anything. The ID must refer to one of the organization's own marketplaces, because a member's personal one returns 403. Her company is on Claude Enterprise, the only kind of organization with the Plugins API. Claude Platform (Claude Console) organizations and those with HIPAA readiness enabled don't have it.